**roadmap-update: Reprioritize**

"Reprioritize" is the roadmap-update operation, in Anthropic's Product Management plugin, that changes the order or priority of roadmap items. The skill tells Claude to ask what changed, giving new information, a strategy shift, a resource change and customer feedback as the possibilities. Claude may apply a prioritization framework if one is helpful; the skill names RICE (Reach, Impact, Confidence, Effort scoring), MoSCoW (Must, Should, Could, Won't have), ICE (a simpler scoring method than RICE) and value-vs-effort. It then shows a before/after comparison.